**Q: What does a working file-protection script for a Claude Code `PreToolUse` hook look like?**

Save this as `.claude/hooks/protect-files.sh`:

```bash
#!/bin/bash
INPUT=$(cat)

FILE_PATH=$(echo "$INPUT" | jq -er '.tool_input.file_path // ""') || { echo "Blocked: can't read hook input" >&2; exit 2; }

FILE_PATH="${FILE_PATH//\\//}"

PROTECTED_PATTERNS=(".env" "package-lock.json" ".git/")

for pattern in "${PROTECTED_PATTERNS[@]}"; do
  if [[ "$FILE_PATH" == *"$pattern"* ]]; then
    echo "Blocked: $FILE_PATH matches protected pattern '$pattern'" >&2
    exit 2
  fi
done

exit 0
```

The script reads the hook input from stdin and extracts the path with `jq`. Unreadable input exits 2, which blocks the call, while a missing `file_path` becomes an empty string and isn't blocked. Windows backslashes are normalized so the patterns match. A matching path exits 2 with a stderr message; any other path exits 0. It guards `Edit` and `Write` only, so shell commands can still change these files.